Ahmed, a network administrator at a college, hears in late October that a lecturer's Zoom classes had choppy calls in early September. He wonders whether the quality data for those sessions can still be retrieved. According to the data retention notes in the usage reporting guide of the Zoom plugin for Claude, Zoom's QSS (Quality of Service) data is available for 30 days. Sessions from early September fall outside that window by late October.

The same notes list 12 months for meeting and webinar reports, so the report of the class itself outlasts its QSS data by a wide margin. Participant reports have a short window as well, at 1 month after the meeting ends. For future complaints, Ahmed has to look at QSS data within the 30 days that the guide says it is available.